For a quarterly review, an engineering manager asks his intern to fetch three months of Claude token usage in one call, and separately an hour-by-hour view of one launch day.

Both use the Claude API's beta endpoint `GET /v1/organizations/analytics/usage`, whose range may span at most 31 days, so the quarter takes several requests. The `ending_at` parameter is the exclusive end of the range. Without `time_bucket_width`, it defaults to the earlier of now and `starting_at` + 31 days. With `time_bucket_width` set, as in the hourly view, `ending_at` is required:

```
GET /v1/organizations/analytics/usage?starting_at=2026-03-10T00:00:00Z&ending_at=2026-03-11T00:00:00Z&time_bucket_width=1h
```

When `group_by[]` contains `claude_project_id` or a tag, the range limit can be lower and `ending_at` can be required. The endpoint needs a `read:analytics` API key or an Admin API key, and organizations with HIPAA readiness enabled get a 400.